**I've managed modernization programs for a long time, and I recall the Anthropic and Deloitte webinar on code modernization claiming results in weeks instead of years. Am I remembering that correctly?**

You are. The description of "Transform Legacy Systems into Strategic Assets: Code Modernization with AI" says that enterprises are achieving modernization outcomes "in weeks, not years." It attributes this to two things used together: Claude Code and tested frameworks for an AI-driven software development life cycle. The same description adds that enterprises reach these outcomes while preserving critical business logic and reducing risk. The timeline is the claim made in the webinar's description, and the on-demand session from Anthropic and Deloitte invites viewers to see how enterprises are doing it.